**Message Threads: organization settings that rule them out**

Message threads are a beta of the Claude Messages API (header `message-threads-2026-08-12`) in which the server briefly keeps a conversation, so each later request sends just the new messages. The feature isn't supported for organizations that have HIPAA readiness enabled. It also isn't supported for organizations that have Inference hooks enabled. Either setting alone is enough. Those organizations send Messages API requests without the `thread` field, including the full conversation each turn.